Claude identity verification rejects four categories of documents. Photocopies, screenshots, scans, and photos of a photo are not acceptable. Digital or mobile IDs, such as mobile driver's licenses, are excluded as well. Non-government IDs do not qualify, which covers student IDs, employee badges, library cards, and bank cards. Temporary paper IDs are the fourth category. Anthropic requires an original, physical government-issued photo ID instead.